Halfway through planning speed tests for a customer-support bot on the Claude API, a team finds that its list of experiments would spend every dollar approved. Someone proposes skipping the last confirmation and reporting the numbers gathered along the way.

A measured latency search, which weighs many speed changes on an eval, protects that last step. The final re-run puts the chosen results through one fresh full pass over the eval, and its numbers are the ones reported. The team holds back enough for that pass, plus two rounds of removing each kept change once. Removal means switching off one adopted change at a time, which shows that change's share.

The team sets this reserve aside when pricing the plan. If the money falls short, experiments are cut before the reserve is.